**`AnthropicBeta` (Claude API Beta reference)**

`AnthropicBeta` is the type that the Claude API's Beta reference gives for beta names, the values that can be sent in the `anthropic-beta` header. Its definition reads:

```
AnthropicBeta = string or "computer-use-2024-10-22" or "computer-use-2025-01-24" or "output-128k-2025-02-19" or 54 more
```

A value may therefore be a string or one of the listed names. Three of those names are spelled out in the definition line, and 54 more complete the list.